Ines is building a homework helper for iPad and wants Claude to look things up online and run calculations in code. She had begun writing an on-device search function and was dreading a code runner.

Server-side tools in Claude for Foundation Models cover both. The beta Swift package, which targets the OS 27 betas, offers web search, web fetch, and code execution. They run on Anthropic's infrastructure within a single round-trip, and she configures them per model with `serverTools:`:

```swift
let model = ClaudeLanguageModel(
  name: .sonnet5,
  auth: auth,
  serverTools: [
    .webSearch(maxUses: 5),
    .codeExecution,
  ]
)
```

The `auth` value is her credential mode, such as `.appAttest(clientID:)`. These tools are distinct from the Foundation Models framework's `tools:` array. That array holds client-side tools, which the framework invokes on the device, so it remains the place for any function that has to run inside her app.